A 700k-word corpus fits within 1M tokens on older Claude models, which hold about 750k words in that space (roughly 150k words per 200k tokens). The same corpus exceeds the roughly 555k words, or 2.5M Unicode characters, that 1M tokens represents on models with newer tokenization. The dividing line is the current Claude tokenizer, which was introduced with Claude Opus 4.7.